A numerically right answer can still fail an evaluation because of how it is formatted. One recorded case is `$11,614.72` against an expected `11614.72`: the only differences were a leading dollar sign and a comma separating thousands, yet the task was scored incorrect. The evaluator prompt had told the agent, "For numeric responses, provide just the number". This happened on the compound interest task in the sample report of the Claude Cookbook's Python notebook "Tool evaluation", published September 10, 2025, which sets its model to `claude-sonnet-4-6`.